**Forum answer: "The error says different conversation, but not what is different"**

> My agent on `claude-sonnet-5-6` gets a 400 from the Claude API: "The block is bound to a different conversation." Nothing follows about what changed. It compacts long sessions and runs behind a proxy that another team owns.

That error means a thinking block failed the prefix check of preserved thinking: content before the block changed after Claude produced it. The message names the change only where the API can tell, so in your case you have to compare the requests yourself.

Look at compaction first. One known cause is a request that includes a compaction block while still carrying the messages which that block summarizes.

Next, narrow the range. Send the beta header `thinking-binding-controls-2026-08-01`, with `thinking.type` set to `"adaptive"` and `thinking.block_binding.prefix_mismatch_behavior` set to `"drop_block"`. The response's `input_transformations` array then reports the dropped blocks:

```json
{
  "type": "thinking_dropped",
  "path": "messages.3.content.0",
  "reason": "prefix_binding_mismatch"
}
```

Take the first entry with that reason. Its `path` always refers to the request as you sent it, which the position in the 400 error does not guarantee. Compare `system`, `tools`, and `messages` up to that `path` with the conversation at the time the block was produced. When all of the blocks show up as entries, `system` and `tools` are the place to start.

Then check the proxy. Because it isn't yours and sits between you and the API, compare the body that it sends with the body that you handed to it, and tell its maintainer what you find.

For readers who have only a suspicion, and aren't using Claude Code: capture the request bodies of one conversation that includes a compaction or a tool change. Compare each body with the previous one, leaving out its new turns.